**`plugin.json`, the Claude Code plugin manifest**

`plugin.json` is the manifest of a Claude Code plugin, the JSON file that names the plugin. It sits in a `.claude-plugin/` folder inside the plugin's root directory, for example at `my-plugin/.claude-plugin/plugin.json`:

```json
{
  "name": "my-plugin",
  "description": "Migrated from standalone configuration",
  "version": "1.0.0"
}
```

This example uses `name`, `description`, and `version`. The Claude Code plugin manifest reference documents every field that the file accepts, along with each path rule and directory.